A product engineer named Tomasz is planning three features. A chat assistant should use a lookup function only when needed, a scoring job should call one specific function every time, and a router should always call some function from a list, whichever fits.

Each case matches one option of the `tool_choice` parameter in Claude tool use, as laid out in the Claude Cookbook "Tool choice" notebook published May 15, 2024. With `auto`, Claude decides whether to call any provided tool at all, which suits the assistant. With `tool`, Claude must always use one particular tool, which suits the scoring job. With `any`, Claude has to use one of the provided tools but picks which one, which suits the router.

Model support differs: Claude Haiku 5.5 accepts `tool` and `any`, while Claude Opus 5.5, Claude Sonnet 5.5, and Claude Fable 5.1 reject them with a 400 error.